Claude Duet's browser is designed to hide sensitive fields for passwords and card numbers from Claude, but websites are built differently and it may not recognize every one. Anthropic gives two tips to users who take control of the browser. They should click "submit" or clear sensitive details before handing back control or stepping away, and they should use the sign-in form inside the Claude app when it appears, since it is the best way to enter a password.